Marcus, a freelance copywriter, is taking a salaried job and no longer needs the Claude subscription he pays for. He'd like to shut the whole account down this afternoon.

Because he is on a paid plan, there are steps to take first. Before deleting a Claude account on a Pro or Max plan, he should:

1. Cancel the subscription from his Billing settings.
2. Wait until the current subscription period ends.
3. Delete the account once the subscription has lapsed.

So today Marcus can cancel, while the deletion waits until his current period is over. That gap is a useful time to export his Claude data on web or desktop, since deleting the account is permanent and removes access to his conversations, projects and other saved data.